Two services at a furniture retailer extract product specs from supplier sheets with Claude. The PHP one builds its request from a class without complaint, while the Java one has its class-based schema rejected over a constraint, and the developer suspects a bug.

The behavior is a difference between the SDKs' helpers for structured outputs, the Claude API feature that makes responses follow a schema. The TypeScript, C#, Go (struct as schema, in beta) and PHP helpers transform the schema that they build from a type. The Claude Java SDK does not. When a class is passed to `outputConfig()`, it derives a JSON schema and validates it locally, and that validation rejects constraints the API does not support.

The fix on the Java side is to remove the unsupported constraint, so that the class given to `outputConfig()` uses only constraints that the API supports.